**The five arguments of `WorkloadIdentityCredentials`**

`WorkloadIdentityCredentials`, imported from `anthropic` in the Python SDK, takes a token provider and four IDs for Claude API Workload Identity Federation:

```python
import os
import anthropic
from anthropic import WorkloadIdentityCredentials

client = anthropic.Anthropic(
    credentials=WorkloadIdentityCredentials(
        identity_token_provider=get_sts_web_identity_token,
        federation_rule_id=os.environ["ANTHROPIC_FEDERATION_RULE_ID"],
        organization_id=os.environ["ANTHROPIC_ORGANIZATION_ID"],
        service_account_id=os.environ["ANTHROPIC_SERVICE_ACCOUNT_ID"],
        workspace_id=os.environ.get("ANTHROPIC_WORKSPACE_ID"),
    ),
)
```

Here `get_sts_web_identity_token` is a function, defined by the developer, that calls AWS STS and returns the identity token as a `str`. It is passed without being called, so the SDK asks STS again on each refresh.